**Where does the container ID go in the Python SDK? In a message, in the tool result, somewhere else?**

It is a top-level argument of `client.messages.create`, named `container`. With programmatic tool calling on the Claude API (code execution tool `code_execution_20260120` or later), a response that pauses for your tool includes a `container` field with an `id`. Copy that ID into the continuation:

```python
response = client.messages.create(
    model="claude-opus-5-6",
    max_tokens=4096,
    container="container_xyz789",
    messages=messages,  # full history plus your tool_result
    tools=tools,  # same array as the original request
)
```

The argument is mandatory while Claude's code is waiting on you. A continuation request that has pending programmatic tool calls but no container ID is rejected by the API. The `expires_at` timestamp next to the ID is not your deadline, since the pending call times out earlier, about 4 minutes after the code makes it.